**`policy-only` transport and `allowedPluginMcpServers` (Claude Desktop on 3P)**

`policy-only` is a value of `transport` on an entry in `managedMcpServers`, a managed-configuration key of Claude Desktop on 3P (third-party deployments). An entry with this transport does not allow its server for plugins when `allowedPluginMcpServers` (since version 2.2553.0) is set. That second key holds the URL patterns of remote MCP servers that plugins can connect, so the server's URL has to be listed there too:

```json
{"allowedPluginMcpServers": [{"serverUrl": "https://*.example.com/*"}]}
```